**Access to MCP tunnels in Claude Enterprise**

Access to MCP tunnels is something an organization requests from its Anthropic account team, and it is one of several conditions. The organization must be on the Enterprise plan, have an Owner, and be located in a supported region. API key creation also has to be turned on, because without it the Owner can't create the tunnel's tokens in claude.ai.